**Q: I'm new to SEO and planning a blog. What can the Ubersuggest plugin for Claude tell me about the phrases people search for?**

That job is called keyword research, and the Ubersuggest plugin's Claude marketplace listing names what it provides. On the numbers side, you get search volume, CPC (cost per click), SEO difficulty and paid difficulty. On the ideas side, you get related keyword suggestions, Google autocomplete ideas, search intent and content ideas. The plugin's tools include `keyword_metrics`, `keyword_overview`, `keyword_suggestions`, `google_suggestions` and `content_ideas`. You ask in plain language once your Ubersuggest account is connected, and data access follows the limits of your Ubersuggest plan.